`rbac_roles` endpoints in the Admin API give read-only access to a Claude Enterprise organization's custom roles and to the permissions that each role grants. The roles themselves originate elsewhere: they are defined in claude.ai organization settings or provisioned by Anthropic, and the API cannot change them. These reads accept the `read:members` scope and work with an organization-level key. What comes back is the catalog of the calling organization only. Claude Console (Claude Platform) organizations do not have these endpoints.